The NPI MCP Connector is the provider verification connector used by the Prior Authorization Review Skill in Anthropic's anthropics/healthcare repository. An NPI is the 10-digit number that identifies the ordering provider on a request. The connector offers two tools, which serve to verify a provider's credentials, specialty, license state and active status:

```python
npi_lookup_provider(npi="...")
npi_verify_credentials(...)
```